The operations director of a regional hospital group has four vague worries: how many people work at each site, who is leaving, how groups are represented, and whether the management structure is lopsided. He wants to know which analysis fits which worry.

The people-report skill in Anthropic's human-resources plugin, from the knowledge-work-plugins repository, defines four report types that line up with them. Headcount is a current snapshot of the organization by team, location, level, and tenure. Attrition is a turnover analysis that separates voluntary from involuntary departures, breaks them down by team, and shows trends. Diversity gives representation metrics by level, team, and pipeline. Org Health covers span of control (how many people report to each manager), management layers, team sizes, and flight risk (the chance that people leave). He names the type after the command, as in `/people-report headcount`.